SonarQube, as SonarSource describes it in the listing for its Claude marketplace plugin, uses multi-layered analysis. Deterministic verification is the foundation of that analysis, and AI-powered capabilities complement it. SonarSource says this design is what allows Sonar to enforce an organization's standards "consistently, repeatedly, and automatically." The plugin brings SonarQube's code quality and security checks into the agent coding loop.